**Q: I edited `~/.claude/settings.json` on the runner host and started a new session, but my change didn't show up. What did I miss?**

A: You need to restart the runner. In Claude Code self-hosted environments, in public beta on Team and Enterprise plans, the runner captures a snapshot of the host's `~/.claude/` once, at startup. Each session gets its own config directory seeded from that snapshot, not from the live directory. This is how the `settings.json`, `CLAUDE.md`, hooks, agents, commands, and skills in your runner image become the user-level baseline for sessions. Any config you change on a running host takes effect only after the runner restarts, so starting another session on the same runner process isn't enough.